**`AddJwtBearer` and `ClockSkew` in a C# MCP server**

`AddJwtBearer` is the ASP.NET Core call that validates access tokens for a Model Context Protocol (MCP) server built with the C# SDK on .NET 10. It downloads the authorization server's signing keys, then checks four things on each token: signature, issuer, audience, and lifetime. The lifetime check is lenient by default and keeps accepting a token for five minutes after expiry. Setting `ClockSkew` in `TokenValidationParameters` narrows that window:

```csharp
.AddJwtBearer(options =>
{
    options.TokenValidationParameters = new TokenValidationParameters
    {
        ClockSkew = TimeSpan.FromSeconds(30),
        // issuer, audience and algorithm settings go here too
    };
})
```